A regression in the import, create, read, update or delete logic of Anthropic's Terraform provider, or in `Configure`, will not be caught by the repository's compatibility check, since all of these call the API. Neither will a problem tied to the contents of a file the provider reads, or to a Terraform version different from the one used for the run. These limits apply to `tfcompat`, located in `tools/tfcompat` of anthropics/terraform-provider-anthropic.